**Q: What happens to a 5-minute prompt cache entry if I send `max_tokens: 0` before it expires? Do I pay to write it again?**

No, the request refreshes the entry without a new write. Anthropic measured this on October 20, 2026, on Claude Fable 5.1, Claude Opus 5.5, Claude Sonnet 5.5, and Claude Haiku 5.5, three times per model, with a 10,000-token system prompt. A `max_tokens: 0` request sent 4 minutes after the cache write returned no output, read the whole entry, and wrote nothing. A request 8 minutes after the write still read the whole entry. Without the `max_tokens: 0` request, the 8-minute request read nothing and wrote the prefix again, all 12 times.